`anthropic.MessageNewParams` is the struct that describes a Messages request in the Anthropic Go SDK. A basic request fills in `MaxTokens`, `Messages` and `Model`, then passes the struct to `client.Messages.New` after a context. The call returns the response message together with an error, and the error is checked before the message is used.

```go
message, err := client.Messages.New(context.TODO(), anthropic.MessageNewParams{
	MaxTokens: 1024,
	Messages: []anthropic.MessageParam{
		anthropic.NewUserMessage(anthropic.NewTextBlock("What is a quaternion?")),
	},
	Model: anthropic.ModelClaudeOpus5_6,
})
if err != nil {
	panic(err.Error())
}
```